Some tickets at Gabriel's electronics shop don't fit his fixed sequence of Claude requests, and he is tempted to let Claude pick its own steps and tools. On Claude Platform that build is an agent, and three questions come first:

- Is a better result worth the higher cost and the longer wait?
- Does Claude do this kind of task well?
- Can a wrong step be caught and recovered from, with tests, a review, or a rollback?

If any answer is no, he stays with a workflow (requests in an order his code sets) or a single request. For support tickets, that means keeping the workflow for the kinds whose steps he can list and sending the rest to a person. If a person approves each refund, the third answer is yes, and the other two still need answering.